A backend developer requests a specific model for one parallel worker and later sees it running on the same model as her main session. Her organization restricts the models available in Claude Code.

This is the fallback in Claude Code agent teams (experimental, enabled with `CLAUDE_CODE_EXPERIMENTAL_AGENT_TEAMS=1`). Claude Code checks a teammate's model against any `availableModels` allowlist. A blocked family alias such as `opus` becomes the newest permitted version of that family on the Anthropic API and Claude Platform on AWS. That substitution doesn't cover three cases:

- a blocked value that isn't a family alias
- an alias on a provider with provider-specific model IDs
- an alias whose family has no permitted version

In these cases Claude Code runs the teammate on the lead's model instead. If `CLAUDE_CODE_SUBAGENT_MODEL` is set, Claude Code tries that model first, under the same rules.